**My Agent SDK job exited cleanly, but a few OpenTelemetry spans never showed up. Doesn't a normal exit send everything?**

Not always. The Claude Agent SDK runs the Claude Code CLI as a child process, and that CLI is what exports OpenTelemetry data. It gathers telemetry into batches and sends them on an interval rather than item by item. When the process exits cleanly, the CLI tries to flush whatever is still pending, but that final flush only gets a short timeout. A collector that is slow to respond can miss the cutoff, and those spans are dropped. Shorter export intervals, set with `OTEL_TRACES_EXPORT_INTERVAL`, `OTEL_LOGS_EXPORT_INTERVAL` and `OTEL_METRIC_EXPORT_INTERVAL`, leave less data waiting on that last flush.